# Calls that take exactly one result

Async tools in the Claude Messages API let one tool call receive several results: a running result, marked `status: "running"`, and late results, which follow an earlier result of the same call. Three kinds of call are excluded, each for a different reason and with its own 400 `invalid_request_error`.

**Exclusion by tool type.** Only a custom tool that the request defines can have async calls. The wait tool and the bash tool are examples of tools that aren't custom. Treating one of their calls as async yields `only when the call's tool is a custom tool that the request defines`. The remedy is to replace that call's results in `messages` with one final result, sent once the tool has finished, as for any tool call.

**Exclusion by caller.** In programmatic tool calling, the call comes from code that Claude wrote, and such a call can't be async. A result with `status: "running"` returns ``a `tool_result` for a call made by a program``, and a final result must be sent in its place. The code waits about 4 minutes for that result.

**Exclusion by content.** A call that returns `tool_reference` blocks accepts one result only. A running or late result with such a block in its `content` returns ``a `tool_result` that holds a `tool_reference` block``, even when it is the only block. Where the call's first result caused the error, the application waits for the tool to finish and sends one final result containing the `tool_reference` blocks and nothing else. Text, an image, or a document beside them leads to a second error, `cannot be mixed with other content`.

These messages apply to Messages API requests. Claude Managed Agents sessions with async tools have their errors documented separately.